To give everyone in an organization an HTTP MCP server named `search`, reachable at `https://search.example.com/mcp`, an administrator edits `managed-settings.json` for Claude Code v2.1.259 or later. The server's name becomes a key, its `type` and `url` go inside, and the whole entry is nested under `managedMcpServers`. Claude Code ignores the same block, with a warning, in user, project and local settings.

```json
{
  "managedMcpServers": {
    "search": {
      "type": "http",
      "url": "https://search.example.com/mcp"
    }
  }
}
```